Managing, playing or downloading a Zoom Video SDK recording saved to a customer's own bucket is done with the Video SDK Cloud Recording APIs. Responsibility for such a recording is split: the customer or AWS looks after the actual files in S3, while Zoom holds the metadata, which is handled through Zoom APIs or the web portal. The Zoom plugin for Claude marks this split as important for recordings made with BYOS, Bring Your Own Storage.